# Expected and Unacceptable Behavior in Claude for Legal Compared

The Code of Conduct of Anthropic's GitHub repository `anthropics/claude-for-legal` sets two lists side by side. One describes what participants should do, and the other describes what they must not do. Both serve a single commitment: a welcoming and respectful environment for all participants, whatever their age, body size, disability, ethnicity, gender identity and expression, level of experience, nationality, personal appearance, race, religion, or sexual identity and orientation.

Each list has five items, shown here in the order that the code gives them. The rows are not matched pairs.

| | Expected behavior | Unacceptable behavior |
|---|---|---|
| 1 | Use welcoming and inclusive language | Harassment, intimidation or discrimination in any form |
| 2 | Respect differing viewpoints and experiences | Trolling, insulting or derogatory comments, and personal or political attacks |
| 3 | Accept constructive criticism gracefully | Public or private harassment |
| 4 | Focus on what is best for the community and the project | Publishing others' private information without explicit permission |
| 5 | Show empathy toward other community members | Other conduct that could reasonably be considered inappropriate in a professional setting |

Criticism shows the boundary between the two columns. Constructive criticism is something that a participant is expected to accept with grace, while insults, derogatory comments and personal attacks fall on the unacceptable side.

A participant who violates the code may receive a warning, a temporary ban or permanent removal from project participation, and the project maintainers determine which applies. Maintainers are bound as well: one who fails to follow the code or fails to enforce it may face those same consequences.